Chat bubbles in an allotment-gardening app are drawn from two values: who spoke and what was said. The developer wants to hear how `claude-opus-5-6` answers planting questions, and expects to write an adapter that reshapes replies for his OpenAI Python SDK code.

He can skip the adapter. OpenAI SDK compatibility lets an official OpenAI SDK call the Claude API, and its responses fully support `choices[].message.content` for Claude's reply and `choices[].message.role` for the author role.

```python
import os
from openai import OpenAI

client = OpenAI(
    api_key=os.environ.get("ANTHROPIC_API_KEY"),
    base_url="https://api.anthropic.com/v1/",
)
response = client.chat.completions.create(
    model="claude-opus-5-6",
    messages=[{"role": "user", "content": "When should I sow leeks?"}],
)
message = response.choices[0].message
print(message.role, message.content)
```

The layer suits this kind of trial. For the full feature set, including PDF processing, citations and prompt caching, Anthropic recommends the native Claude API.